An ambulance service wants Claude to tidy up paramedics' run notes, which contain protected health information (PHI). Its developer has chosen Claude in Microsoft Foundry with the Hosted on Azure option and needs to know which agreements must exist first.

HIPAA readiness is Anthropic's arrangement for organizations that handle PHI. Claude in Microsoft Foundry is an eligible service for it when these are in place:

- a Business Associate Agreement (BAA) with Anthropic
- the HIPAA configuration enabled on the Azure subscription, requested through the Anthropic account team
- a BAA with Microsoft, required for deployments hosted on Azure

Since this deployment is hosted on Azure, all three apply. Meeting them still leaves Claude Code through Foundry uncovered, so run notes stay out of Claude Code sessions. HIPAA readiness has other exclusions, which the team should check before sending PHI.